**Where the Claude Code Telegram plugin gets its bot token**

The MCP server of Anthropic's Telegram plugin for Claude Code needs the bot's token in a variable called `TELEGRAM_BOT_TOKEN`. A value set in the shell environment wins over the one stored in `~/.claude/channels/telegram/.env`. That file may be created manually, or Claude Code can write the `TELEGRAM_BOT_TOKEN=...` line when the user passes the token to the plugin's configure command:

```
/telegram:configure 123456789:AAHfiqksKZ8...
```